**Q: We've got our university's Claude for Education plan running. Is it a fixed package, or do we get a say in what our users can do?**

You get a say. After getting started with the plan, administrators choose which Education features they want to use and configure them in the account. Those features include:

- Project visibility and sharing
- Connectors, which extend Claude's capabilities
- Web search

Each has its own Claude Help Center article: "Project visibility and sharing," "Use connectors to extend Claude's capabilities," and "Enable and use web search." The people responsible for setting up and managing the account are its Admins, Owners, and Primary Owners.